Starting from only a prompt template, with no example values and no prepared plan, you can still get a first synthetic test case. In the Claude Cookbook's Python recipe for synthetic test data, which uses `claude-sonnet-5-5`, leaving `planning_text` as `None` means that Claude does its own planning, and leaving `USER_EXAMPLES` as `[]` means that it invents the value of each placeholder unaided. The notebook-defined function that makes this request through the Claude API is `get_test_data`, and the returned text is stored in `result`:

```python
result = get_test_data(prompt_template, USER_EXAMPLES, planning_text)
```